Mei-Ling is writing setup instructions for customers who will add her translation agency's remote MCP server to Claude by URL. Her draft tells everyone to generate a secret along with their client ID, and a tester asks whether that step is truly needed.

It depends on her authorization server. In Claude's custom connector dialog the OAuth client secret is optional. A customer needs one only if the authorization server requires confidential-client authentication, meaning that the client must prove its identity with a secret. The guidance for developers is to require a client secret only for confidential clients. If Mei-Ling's server does not demand that kind of authentication, she can delete the step, and customers who registered a client with her enter just the client ID. If it does, her instructions should keep the secret and say that it goes in the dialog.